A data science lead approved a news site for Claude in Slack, yet Claude still can't open its articles. A few package installs ignore her rules too.

Her rules are Claude Tag domain entries, the allow and block rules in a Bundle (the API is in beta for Claude Enterprise organizations). They affect only requests routed through Agent Proxy. In an environment that Anthropic hosts, several kinds of request fall outside them:

- Pages Claude opens with its fetch tool
- Plain HTTP requests
- Some package installs

Domain entries neither permit nor refuse these. The environment's network access setting decides them, so editing hosts, methods or paths in a Bundle changes nothing for such traffic. To let the fetch tool open the news site, she needs the channel's environment to allow that host.